**Updating a custom skill for Claude: the enhance, version and test workflow**

The Claude Cookbook notebook "Building custom Skills for Claude", published October 15, 2025, updates an existing custom skill in three steps. A custom skill is a package of specialized expertise that an organization creates to teach Claude its workflows. First, the notebook enhances the skill by editing files in its local directory, such as `interpret_ratios.py` inside `analyzing-financial-statements`. Second, it uploads that directory as a new version of the same skill ID with the Anthropic Python SDK. Third, it tests the updated skill with a prompt.

```python
version = client.skills.versions.create(skill_id=skill_id, files=files_from_dir(skill_path))
```